An attacker who compromises a defensive agent gains powerful capabilities. Hardened runtime environments and strong integrity verification are meant to ensure that such a compromise has not occurred. Least privilege constrains what the agent is able to do, even when the system is trusted, and its automated responses are confined to specific, clearly bounded actions. In Anthropic's Zero Trust for AI agents guide, these recommendations fall under the names verified integrity and limited blast radius.